**How to generate marketing variations with the Claude Cookbook orchestrator-workers recipe (Python)**

This recipe uses an orchestrator LLM call to choose writing approaches and worker LLM calls to write each one. Marketing copy suits it: different products gain from different angles, the best variations depend on features and target audience, and the orchestrator can adjust its strategy to the input where a fixed template cannot.

1. Prepare Python 3.9 or higher, run `pip install anthropic`, and set `ANTHROPIC_API_KEY`. Define the recipe's `FlexibleOrchestrator` class, which takes two prompt templates and defaults to `claude-sonnet-5-5`.

2. Write the planning template. It inserts `{task}`, requests 2-3 distinct approaches, and asks for an `<analysis>` block and a `<tasks>` block whose `<task>` entries each carry a `<type>` and a `<description>`.

```python
ORCHESTRATOR_PROMPT = """
Analyze this task and break it down into 2-3 distinct approaches:
Task: {task}
Return your response in this format:
<analysis>
Explain your understanding of the task and which variations would be valuable.
Focus on how each approach serves different aspects of the task.
</analysis>
<tasks>
<task>
<type>formal</type>
<description>Write a precise, technical version that emphasizes specifications</description>
</task>
<task>
<type>conversational</type>
<description>Write an engaging, friendly version that connects with readers</description>
</task>
</tasks>
"""
```

3. Write the worker template. It hands each worker the original task, a style and guidelines, and collects the copy inside `<response>` tags.

```python
WORKER_PROMPT = """
Generate content based on:
Task: {original_task}
Style: {task_type}
Guidelines: {task_description}
Return your response in this format:
<response>
Your content here, maintaining the specified style and fully addressing requirements.
</response>
"""
```

4. Create the orchestrator with both templates and call `process()` with a task string and a context dictionary.

```python
orchestrator = FlexibleOrchestrator(
    orchestrator_prompt=ORCHESTRATOR_PROMPT,
    worker_prompt=WORKER_PROMPT,
)
results = orchestrator.process(
    task="Write a product description for a new eco-friendly water bottle",
    context={
        "target_audience": "environmentally conscious millennials",
        "key_features": ["plastic-free", "insulated", "lifetime warranty"],
    },
)
```